Campaigns in a tabletop role-playing bot run for weeks as single conversations. The bot runs on Vertex, and its developer wants the `roll_dice` tool to carry a clearer description, including in games already under way.

On Vertex, as on Bedrock Mantle, the only header for mid-conversation tool changes is `mid-conversation-tool-changes-2026-07-01`, which adds and removes tools by reference. Redefining a tool under its existing name takes a different beta, `inline-tools-2026-09-15`, offered on the Claude API, Claude Platform on AWS, Claude Models on Google Cloud (Anthropic managed) and Microsoft Foundry. Without that beta, no content block can change a tool that keeps the same name.

So the bot should keep the text of `roll_dice` frozen for each running campaign and give the new wording only to campaigns that start fresh. Rewriting the entry in `tools[]` is no shortcut: it restarts the prompt cache and invalidates earlier thinking blocks.